Templates, examples, database schemas and API documentation can be kept ready for Claude without being loaded in advance, and so can extra Markdown instructions and executable scripts. Claude touches any one of them only when it is referenced, for example by the main instructions in `SKILL.md`. Until then the token cost is none. Agent Skills on Claude Platform group these bundled, as-needed files under Level 3+, the stage that follows metadata and the main instructions.